**Q: Zoom webhook endpoint: when do I send the 200?**

After the event is safely stored. The Zoom plugin's guide "Automatic Skill Chaining: REST API + Webhooks" gives this as one of its failure-handling minimums: webhook ingestion should always return `200` after a durable enqueue or local persistence. In practice the handler receives the event, writes it to a durable queue or saves it locally, and then responds with `200`. The guide's reference architecture shows the same flow: Zoom sends to a webhook ingress that handles signature verification and URL validation, the ingress passes events to a queue, and event processors read from that queue to update state and send downstream notifications.